An email-triage service on Claude Opus 5 sorts incoming messages into three folders. One teammate set effort to `max` across the whole app months ago. Another has just added a setting to skip reasoning for the sorting step, and that step now fails with a 400.

Claude Opus 5 thinks by default and does allow thinking to be turned off, on one condition: effort must be `high` or lower. Pairing `"thinking": {"type": "disabled"}` with effort `xhigh` or `max` is rejected. The fix is to override effort for the sorting call in its Messages API body:

```json
"thinking": {"type": "disabled"},
"output_config": {"effort": "high"}
```

This works on Claude Opus 5 but does not carry forward. Claude Opus 5.5, Claude Opus 5.6 and Claude Sonnet 5.6 return a 400 for `disabled` at every effort level.